The generator behind anthropic-sdk-rust writes `REVIEW.md`, workflows under `.github/workflows`, and all of CLAUDE.md except "This repository's own rules". Contributors avoid editing such a workflow, because a change tends to conflict with the next codegen push. They don't commit `.stats.yml`, `scripts/mock-spec.json.gz` or any other file that only the generator writes, since those conflict with that push too. They also add no comment that marks code as hand-written or as generated, and they remove one from a block they are already editing.